**Anything useful I can check myself when the unloaded-comment message survives a refresh?**

Ask another member who can attest whether the Security posture page in claude.ai shows them "This attestation may have a comment that couldn't be loaded." as well. That helps tell the causes apart. When the page failed to load comments for you, your colleague might load it without the message. When one stored comment cannot be loaded, every member gets the message, because the organization's comments load together.

Since the message outlasted a reload, contact your Anthropic account team. The warning against clearing still applies at this stage: clearing the attestation might not end the message, and it deletes any comment on that attestation in a way that cannot be undone.